# Reading an attachments response field by field

A Claude Enterprise organization lists a project's attachments through the Compliance API with one GET request. The Compliance Access Key needs `read:compliance_user_data`.

```bash
curl --fail-with-body -sS -G \
  "https://api.anthropic.com/v1/compliance/apps/projects/claude_proj_01KGp4eZNug9ri4kE35RSppq/attachments" \
  -H "x-api-key: $ANTHROPIC_COMPLIANCE_ACCESS_KEY" \
  -H "anthropic-version: 2026-10-21"
```

```json
{
  "data": [
    {
      "id": "claude_file_01UaT9wBcDfGhJkLmNpQrSv7",
      "created_at": "2026-04-10T08:09:10Z",
      "filename": "dashboard_mockup_v1.pdf",
      "mime_type": "application/pdf",
      "size_bytes": 482133,
      "md5": "56367e4d2705cc9c025ad07424e944f0",
      "type": "project_file"
    },
    {
      "id": "claude_proj_doc_01YnT8sBcWvUtXzQpMkRfDgH",
      "created_at": "2026-04-10T08:09:11Z",
      "filename": "requirements.md",
      "mime_type": "text/plain",
      "type": "project_doc"
    }
  ],
  "has_more": false,
  "next_page": null
}
```

**The outer object.** `data`, `has_more`, and `next_page` describe one page. With `has_more` at `false`, this listing is complete. Had it been `true`, the next request would carry the `next_page` token as the `page` query parameter, and the loop would repeat until `has_more` turned `false`. A short or even empty page does not end the loop while `has_more` is `true`.

**The first entry.** `dashboard_mockup_v1.pdf` is a `project_file` with `mime_type` `application/pdf`. It carries `size_bytes` and `md5`. Its content comes from Download file content.

**The second entry.** `requirements.md` is a `project_doc`, and it has five fields: `id`, `created_at`, `filename`, `mime_type`, and `type`. The `.md` extension does not change the MIME type, since a `project_doc` is always `text/plain`. A Word file that claude.ai converted to text on being added to the project would appear in this same shape, with a `claude_proj_doc_` ID. Get project document content returns the text.

**The deciding field.** Neither entry includes the content itself. `type` selects the endpoint to call next, and the choice is made for every entry separately because one page can mix both types.